For a quiz-night question generator, the author likes dependencies passed in explicitly: a factory function receives everything it needs and returns a ready Claude client. The tracing pipeline should arrive the same way. The Anthropic TypeScript SDK accepts an OpenTelemetry tracer provider, the object that holds the span processors, directly on the client through `openTelemetry.tracerProvider`.

```typescript
import Anthropic from "@anthropic-ai/sdk";
import {
  ConsoleSpanExporter,
  SimpleSpanProcessor,
  TracerProvider,
} from "@opentelemetry/sdk-trace";

const provider = new TracerProvider({
  spanProcessors: [new SimpleSpanProcessor({ exporter: new ConsoleSpanExporter() })],
});

const client = new Anthropic({ openTelemetry: { tracerProvider: provider } });
```

A `TracerProvider` registers no propagator. The SDK sends the `traceparent` and `baggage` headers with the one registered through `propagation.setGlobalPropagator(...)` from `@opentelemetry/api`, so the generator still makes that registration separately.